Delete Skill Version is the Claude platform operation, within the beta Skills API, that deletes a version of a skill. It uses the HTTP method DELETE. Its path carries two placeholders: `{skill_id}` identifies the skill, and `{version}` identifies which of that skill's versions is to be deleted.

```
DELETE /v1/skills/{skill_id}/versions/{version}
```